Responsibility for Model Context Protocol (MCP) SDKs and their releases stays with the SDK maintainers, just as every other Working Group or Interest Group keeps responsibility for its own work and services. Tooling comes from elsewhere. Shared tools for repository setup, access, CI and publishing go to the SDK Working Group and SDK maintainers, while tools for group setup, membership, communication and infrastructure go to the other groups. The provider in both cases is the MCP Infrastructure Working Group.